An IT administrator at an architecture firm finds an old entry in the organization's Claude Tag setup that still allows certain requests. Nobody needs it any longer, and she wants to remove it from a script.

The entry is a Bundle Domain, which belongs to a Bundle and allows or blocks requests. The beta Claude API removes one through the Delete Bundle Domain method, an HTTP DELETE call to this path:

```
DELETE /v1/organizations/claude_tag/bundles/{bundle_id}/domains/{domain_id}
```

She replaces `{bundle_id}` with the Bundle's identifier, which starts with `capp_`, and `{domain_id}` with the Bundle Domain's identifier, which starts with `apr_`. Before she runs it, she should consider the effect: requests that the entry allowed or blocked are then decided by what else covers them. A read-only Bundle Domain produces HTTP 400 with the error code `domain_read_only`.